**Choosing which Claude API configuration goes to production**

After several cost-saving configurations have been measured, a team has to pick one to cut over to. The choice should weigh two numbers together: how well each configuration scored on the eval and what it cost per task. Charting one against the other exposes the options for which nothing else is both cheaper and better. That boundary is the Pareto frontier, and it is the basis for the cutover.